Sendbird is a messaging platform through which Lotte Homeshopping, a Korean home shopping operator, deployed Claude, Anthropic's AI model. Lotte Homeshopping selected this combination after evaluating numerous solutions over several months, including tests of various platforms and AI providers. Anthropic's case study describes a division of work between the two parts: Claude powers the conversational experiences, and Sendbird handles the messaging infrastructure, security and delivery mechanisms.